**How to check an intake run of the Prior Authorization Review Skill**

The Prior Authorization Review Skill (`prior-auth-review-skill` in the anthropics/healthcare GitHub repository) sets out what its first stage, the Intake & Assessment subskill, does and what Claude should and should not do along the way. A payer's reviewer can compare a run against those instructions.

**Confirm that the intake steps were covered.** The member, service, provider and clinical documents should have been collected. Structured clinical data should have been extracted from the documentation and the evidence mapped to coverage policy criteria. A medical necessity assessment follows, and then a recommendation: APPROVE, DENY or PEND. In default mode, the README says, the AI recommends APPROVE or PEND only.

**Look at how procedure codes were validated.** CPT/HCPCS codes are checked against the CMS Fee Schedule on the web by means of WebFetch.

**Rule out the five listed mistakes.** MCP connectors are the servers used for provider, diagnosis code and coverage lookups. Claude is told not to:

- invent data after an MCP query fails;
- skip the prerequisite checks;
- overwrite an existing file without checking;
- continue past a subskill that had errors;
- send the same codes to the ICD-10 MCP more than once.

**Look for the four expected practices.** Error messages should be clear and actionable, and the user should be offered options when something goes wrong. Each step should include validation of data quality, and MCP calls should be parallel where possible. As one instance, clinical data extraction confidence below 60% triggers a warning with the choice to continue, request additional documentation or abort.